**The name segment of an MCP `_meta` key**

The name is the segment of a `_meta` metadata key that follows the optional prefix in the Model Context Protocol (MCP) 2026-07-28 schema. Unless it is empty, the name MUST start and end with an alphanumeric character (`[a-z0-9A-Z]`). Its interior may contain alphanumeric characters, hyphens (`-`), underscores (`_`) or dots (`.`). In the key below, `io.modelcontextprotocol/` is the prefix and `clientInfo` is the name:

```text
io.modelcontextprotocol/clientInfo
```